# Side by side: organization resources and Managed Agents resources in Terraform state

The Anthropic Terraform provider (beta) manages organization resources and Managed Agents resources, and each group leaves a different footprint in state, the plain-text record that Terraform keeps.

| | Organization resources | Managed Agents resources |
| --- | --- | --- |
| Mostly records | Structure and access | Text that agents work from |
| Examples | How workspaces and service accounts are laid out; federation issuers and rules | Agent system prompts, custom tool schemas, memory content |
| Partial records | Encryption keys appear as identifiers; OpenTelemetry destinations appear as endpoint URLs and header names | A skill file declared with `source` appears as a hash |
| Depends on your choice | Members' names, emails and roles appear if you use the `anthropic_organization_user` or `anthropic_organization_users` data source | A skill file's text appears if you write it as `content` |
| Secrets | None held | Vault credential secrets and a deployment's GitHub repository token are kept out |

## Reading the left column

No secret is stored for organization resources. A reader of that state still learns which people, and which service accounts, are able to act in your organization.

## Reading the right column

Here the stored values are readable in full. A system prompt that you type into configuration is the same text that sits in state. The vault secrets and the GitHub token escape this because they are write-only arguments, which Terraform sends to the API and does not store.

Skills are the case where you control the outcome file by file. Each `file` block on `anthropic_skill` takes exactly one of `source`, a path on disk, or `content`, text written inline. The first leaves a hash behind; the second leaves the text.